**Where do I turn on Research in Claude, and how long will I be waiting?**

Enable Research from the (+) menu in the chat bar. Research is Claude's option for a thorough deep dive: it pulls from all relevant connected tools and the web, then delivers a comprehensive report with citations.

Most Research reports finish in 5 to 15 minutes. A complex investigation can take up to 45 minutes. Claude works in the background as it searches, so allow for that wait when you ask a question that needs a broad investigation.